The request flow of a chat application using Claude on AWS Bedrock (Amazon Bedrock) is a round trip in seven steps. The user submits a message through the web interface, and the application's server receives it. The server uses the Bedrock client to make a request to AWS Bedrock, and that request includes the user message and a model ID, such as Claude Haiku or Claude Sonnet. The chosen model generates text. AWS Bedrock sends back an assistant message with the response, and the server forwards it to the user's browser.